**Getting an awarded supplier price into the quote that needed it**

Some sourcing events begin because a quote needs a supplier to perform a process, such as black oxide on an RFQ line. Once the buyer has chosen a bid, that bid has to reach the quote's cost buildup. The Claude for Manufacturing plugin handles this with a sourced outside-processing line, which goes to the `quote-build` skill. The handoff applies when the event carries `triggered_by.kind: quote`. Claude is directed to produce the line in the form the cost buildup reads and to put it next to the selection record that documents the buyer's decision. This instruction belongs to the `supplier-quote-request` skill.